**Can I still run `plain-language-letters` in the legal-clinic plugin?**

No. In Anthropic's claude-for-legal GitHub repository, the `plain-language-letters` skill of the legal-clinic plugin (Claude for Law School Clinics) is deprecated. During the plugin's v2 rebuild it was split into two more focused skills, and its file is kept only as a redirect for migration. The frontmatter of its SKILL.md marks it as not something a user invokes:

```yaml
name: plain-language-letters
user-invocable: false
```

Its description begins with "Reference: DEPRECATED" and points to the two replacements. Use `/client-letter` for routine correspondence and `/status client` for substantive updates to a client.